An acquisitions counsel is moving to larger deals. Contracts that once counted as significant now look small, his team uses a different data room, and the deal team wants updates on another rhythm. He asks which of these he can reset without redoing setup.

All three fall under the M&A module of the practice profile kept by the corporate-legal plugin in Anthropic's claude-for-legal repository, and the `/corporate-legal:customize` skill can adjust them. The module holds four kinds of settings: materiality thresholds, expressed as contract value, headcount and revenue; the data room platforms that are trusted; the trust level for AI bulk review (Luminance / Kira); and the deal-team briefing cadence. The skill has Claude take one change at a time, so he would update the threshold, the platform and the cadence in turn.